Tool search on Claude Platform comes with a tradeoff between latency and context. Because tool definitions stay out of the context window until Claude asks for them, looking up a tool takes one extra turn, which adds a small amount of latency. In exchange, baseline context usage drops by a large amount, since the definitions are not all loaded upfront.